**We collect feedback through portals in Craft.io. Just curious, can Claude see how those are set up, like the forms and categories, when it's connected?**

The Craft.io MCP server has tools for exactly that area. Craft.io's listing in the Claude marketplace includes six tools related to feedback portals:

```
list_feedback_portals
get_portal_categories
get_portal_companies
get_portal_custom_fields
get_portal_forms
get_portal_importances
```

As the names indicate, `list_feedback_portals` lists the portals, and the five `get_portal_` tools retrieve a portal's categories, companies, custom fields, forms and importances. Your two examples map to `get_portal_forms` and `get_portal_categories`. All six names begin with `list` or `get`.